**I'm already rerunning my baseline config several times to measure eval noise. Feels wasteful. Can those runs tell me anything else about my Claude app?**

They can do double duty. A cost-reduction search includes a model×effort walk, in which you compare combinations of Claude model and effort setting, and that walk opens with a round-0 diagnostic. The repeat runs of your unchanged configuration supply the data for it. While you compute the noise bar (the size a delta must reach to be believed), open the same transcripts and pull out two measurements: output-token share and turns per task. Both come from baseline repeats you have already paid for, so one batch of runs yields the noise bar and the diagnostic inputs together.